RSVPify, the event operations platform with a connector in the Claude marketplace, is headquartered in Chicago, Illinois, and its website is rsvpify.com. The company says it is trusted by over half of the Fortune 500. It also describes its platform as equipped with enterprise-grade security, robust branding controls and bidirectional integrations.